Café owner Marek has spent an afternoon with Claude refining a rustic-looking flyer. His partner suggests trying something sleek and minimal. Marek is willing, but he doesn't want to overwrite the rustic version, so he considers pasting everything into a notes file as a backup.

The flyer is an artifact, a piece of work such as a design or document that Claude opens beside the chat. Marek can keep it and still experiment by editing an earlier message in the conversation. Doing so creates a different version of the chat, and that version has its own artifacts.

He goes back to the message where he first described the look and rewrites it to ask for a minimal style. Claude works on the new direction in the new version of the chat, and his previous work on the rustic flyer is not lost.